# Briefing: Campaign SDK Methods and Smart Embed Events in the Zoom Plugin

**Where the information lives.** The Zoom plugin for Claude sits in the `partner-built/zoom-plugin` directory of Anthropic's knowledge-work-plugins GitHub repository. Its contact-center skill includes a Web Reference Map, a short file that catalogs the APIs, events and methods of Zoom Contact Center on the web. Four surfaces are covered: Smart Embed, the video client, the Campaign SDK and the engagement APIs of a Contact Center App. This briefing takes up two of them.

**Which methods does the Campaign SDK have?** The map names eight. Four are single words: `open()`, `close()`, `show()` and `hide()`. Two share the `waitFor` prefix: `waitForInit()` and `waitForReady()`. The other two are `endChat()` and `updateUserContext()`. The map gives the names only, each written with empty parentheses.

**What does the Smart Embed event surface cover?** According to the map, it spans four groups:

1. Init/config events, which are `zcc-init-config-request` and `zcc-init-config-response`.
2. Engagement and channel events.
3. Contact search request/response patterns.
4. Resize and interaction events.

Request and response pairing shows up twice in that list, once in the two named init/config events and once in the contact search patterns.

**A distinction to keep.** The word "init" occurs on both surfaces. `waitForInit()` is a Campaign SDK method, whereas `zcc-init-config-request` and `zcc-init-config-response` are Smart Embed events, and the map lists them under separate headings.

**Level of detail.** The Campaign SDK methods are listed one by one. For Smart Embed, only the init/config group comes with exact identifiers, and the other three groups appear as descriptions.